**Q: Porting a Python dispatcher for self-hosted Managed Agents to Go. What do the poller arguments turn into?**

In the Claude Go SDK they become fields on `environments.WorkPollerOptions`: `EnvironmentID`, `EnvironmentKey`, `BlockMs`, `ReclaimOlderThanMs`, `Drain` and `AutoStop`, matching Python's `environment_id`, `environment_key`, `block_ms`, `reclaim_older_than_ms`, `drain` and `auto_stop`.

```go
poller := environments.NewWorkPoller(ctx, client, environments.WorkPollerOptions{
    EnvironmentID:      environmentID,
    EnvironmentKey:     environmentKey,
    BlockMs:            param.Null[int64](),
    ReclaimOlderThanMs: param.NewOpt[int64](2000),
    Drain:              true,
    AutoStop:           param.NewOpt(false),
})
```

Your `async for` loop is replaced by three methods for consuming the poller: `poller.Next()`, `poller.Current()` and `poller.Err()`. The null `BlockMs` above corresponds to Python's non-blocking `None`, and a numeric value has to be from 1 to 999.